**What Anthropic does as Processor for a Claude for Work account**

The Processor role, which Anthropic holds for Claude for Work accounts (Team or Enterprise plan), comes with a limit on how User-submitted data is handled. Anthropic only processes the data as instructed by the customer, and it does so in order to provide the Claude service. The instructions come from the customer because the customer is the Controller, the party with control over its Users' data under the Commercial Terms of Service.